# Three Example Plugins Compared: Minimal, Standard and Full-Featured

Anthropic's knowledge-work-plugins GitHub repository contains a plugin named cowork-plugin-management, and inside it a skill named create-cowork-plugin. That skill's file `references/example-plugins.md` supplies three complete plugin structures at different levels of complexity, intended as templates for Phase 4 of the skill, the implementation step.

| Level | Sample plugin | Components | Skills |
|---|---|---|---|
| Minimal | `meeting-notes` | One skill, nothing else | `meeting-notes` |
| Standard | `code-quality` | Skills plus MCP | `coding-standards`, `review-changes`, `fix-lint` |
| Full-featured | `engineering-workflow` | Skills, agents, hooks and MCP | `team-processes`, `standup-prep`, `create-ticket` |

## What stays the same

Each of the three has a manifest, the JSON file that describes the plugin, at `.claude-plugin/plugin.json`. Each keeps every skill in a folder of its own, as `skills/<skill-name>/SKILL.md`, and each has a `README.md` at the plugin root.

## What changes

The minimal plugin consists of that base alone. Its three files are `.claude-plugin/plugin.json`, `skills/meeting-notes/SKILL.md` and `README.md`.

The standard plugin combines domain knowledge, user-initiated actions and external service integration. Besides growing to three skills, it gains a `.mcp.json` file at the plugin root, which lists the MCP servers through which the plugin reaches an outside service.

The full-featured plugin uses every component type, with tool-agnostic connectors. Beyond its skills, it has an agent in `agents/ticket-analyzer.md`, hooks in `hooks/hooks.json`, a `.mcp.json` file and a `CONNECTORS.md` file. Its `team-processes` skill also carries a supporting file, `references/workflow-guide.md`.